Code that already calls `client.messages.create(...)` or the beta `client.beta.sessions.*` methods on an `Anthropic()` client keeps those calls, and its unprefixed model IDs such as `claude-opus-5-6`, when it moves to Claude Platform on AWS. What differs is how the client gets constructed. In Python, with the region and workspace ID set in the environment, the replacement is `AnthropicAWS`:

```python
from anthropic import AnthropicAWS

client = AnthropicAWS()  # in place of Anthropic()
```